The publishing setting for an organization's library in Claude determines how members may publish the skills and plugins they built to that library. Owners of the organization set it in admin settings on claude.ai. Anthropic's changelog lists three values to choose from: Open, Requires review, or Off.